**Enterprise Analytics API, SCIM, and Compliance API by plan**

The Enterprise Analytics API, SCIM, and the Compliance API are available on only one Claude subscription plan: Enterprise. They are not available on Pro, Max, Ultra, or Team. This plan comparison for Claude Code applies to sign-ins with a claude.ai account. Enterprise organizations that have the HIPAA configuration applied get some plan features turned off.